Marta runs infrastructure for a logistics startup. She has drafted rules about how many people must sign off on changes, but she worries that a mistake could block releases. Her plan was to compare past pull requests against the draft by hand in a spreadsheet.

Claude Approvals has a built-in way to try a policy: start it in observe mode by setting `mode: observe` in `.claude/approvals.yml`. The **Claude Approvals** check on each evaluated GitHub pull request then shows what the policy would decide, and a title that starts with **(observe mode)** means the policy wasn't enforced when the check ran.

The trial is not free: reviews and classifier runs (a model's judgments, such as how risky a change is) are billed to usage credits in observe mode. Approvals is in public beta on Team and Enterprise plans, as part of Claude Ship, on github.com including GitHub Enterprise Cloud.